# Claude Enterprise rollout FAQ: accounts, data, and where to ask

**Who makes the rollout decisions?**
The five decisions of a Claude Enterprise rollout are organization-wide settings, and they take Owner-level access. For that reason the Claude Academy course "Deploying Claude Enterprise with Confidence" is written for the Owner, the admin leading or assisting the rollout.

**Some employees have personal accounts on our email domain. What brings them in?**
Domain claiming does. The setting brings personal accounts on the company's email domain into the organization.

**Can we switch domain claiming off if we change our minds?**
No. After it is on, it cannot be reversed.

**Is the data retention period just as permanent?**
The period is not, since you can change it whenever you like. Deletions are permanent, though. A conversation removed under a shorter retention window is gone for good, even if the window is lengthened afterward.

**Which decision does retention belong to?**
It falls under Visibility, the last of the five decisions, after Structure & Identity, Access, Governance, and Spend. Visibility settles what the company can measure and how long data is kept. It is also the means of measuring how the other four decisions turned out.

**Where do we find setup instructions?**
Help center articles cover the step-by-step mechanics.

**What about a question specific to our own configuration?**
Ask the account advisor, if your organization has it. It is an AI assistant found in organization settings.